OAuth for remote MCP servers, covering SSE and HTTP, reached Claude Code in the release that also made Streamable HTTP MCP servers supported and let users @-mention MCP resources; that release was 1.0.27. Discovery of the MCP OAuth Authorization Server came separately and later, in version 1.0.35 of Anthropic's agentic terminal coding tool.